**Q: Can a nasty tool schema hang my MCP validator?**

It can burn CPU if nothing limits it. SEP-2106, the Model Context Protocol (MCP) proposal created on 2026-01-06, warns that composition keywords (`anyOf`, `oneOf`, `allOf` and `if`/`then`/`else`, which combine or conditionally apply subschemas) together with `$defs` make schemas expressive, but that pathological combinations can be expensive to validate. A malicious tool definition could exploit this as a CPU denial-of-service vector against the validator.

Implementations SHOULD apply reasonable bounds. The proposal offers three examples: a maximum schema depth, a cap on the total number of subschemas, or a time budget for each validation. Bounding the work does not replace validation, since implementations MUST still validate all tool inputs and outputs against their declared schemas.